**Running lint and tests without prompts while blocking `.env` reads in Claude Code**

Suppose you want Claude Code to run your lint and test commands with no approval prompt, and you also want `.env` files kept out of its reach. One edit to your user settings file, `~/.claude/settings.json`, covers both goals:

```json
{"permissions": {"allow": ["Bash(npm run lint)", "Bash(npm run test *)"], "deny": ["Read(./.env)", "Read(./.env.*)"]}}
```

Every string here is a rule made of a tool name, `Bash` or `Read`, and the action it concerns. The `allow` and `deny` lists both sit under the `permissions` key.